A band's market target, a benchmark differential, a category gender pay gap and an employee target are the four subjects named by the explanation tools that Ravio offers to Claude users. In that order, the tools are `explain_band_market_target`, `explain_benchmark_differential`, `explain_category_gender_pay_gap` and `explain_employee_target`. They are part of the Ravio MCP, the Claude marketplace integration that brings Ravio's compensation data into a conversation with Claude.